**Q: I tried joining `request_id` from Claude for M365 traces against the `request-id` HTTP headers we log, and nothing matches. What's wrong with my join?**

You are comparing two different identifiers. On the add-in's `agent.stream` span, which covers one model API call of the main conversation, `request_id` is the `id` field of the message that the provider returned for that call. It is not the `request-id` response header, despite the similar name.

The attribute is also absent when the call fails, so failed calls drop out of any join that depends on it.

These spans go to a custom OpenTelemetry collector, which Claude Enterprise organizations can configure, as can direct-provider deployments on Amazon Bedrock, Google Cloud Vertex AI, Microsoft Foundry, or an LLM gateway.